**The exact CSP string for custom eval and hillclimb pages**

`Content-Security-Policy`, set through a meta tag, carries one fixed policy on custom HTML pages in the `claude-api` skill's eval and hillclimb tooling:

```html
<meta http-equiv="Content-Security-Policy" content="default-src 'none'; script-src 'unsafe-inline'; style-src 'unsafe-inline'; img-src data:">
```

With this tag present, nothing embedded in the page can load anything from the network. The `img-src data:` directive determines how pictures are included: each image is inlined as a `data:` URI. The page's scripts and styles are written inline as well.